# Reading eligibility lists and downloading their content in Python

The content of an eligibility list reaches a Python program as a `BinaryAPIResponse`, fetched by GET /v1/user_profiles/eligibility_lists/{eligibility_list_id}/content. Without the `/content` suffix, the same GET request yields a `BetaEligibilityList` object. Dropping the ID as well, to GET /v1/user_profiles/eligibility_lists, yields a `SyncPageCursor[BetaEligibilityList]`. The Anthropic Python SDK nests these three beta operations under user profiles and names them `download(eligibility_list_id)`, `retrieve(eligibility_list_id)` and `list(**params)` on `client.beta.user_profiles.eligibility_lists`.

```python
lists = client.beta.user_profiles.eligibility_lists   # client is the SDK client
lists.download(eligibility_list_id)   # BinaryAPIResponse
lists.retrieve(eligibility_list_id)   # BetaEligibilityList
lists.list(**params)                  # SyncPageCursor[BetaEligibilityList]
```